Three volunteers run an open-source networking tool. They have no budget for a security audit, and they would like someone capable to check their code for flaws regularly instead of once.

OSS Scanner addresses that situation. Anthropic announced its launch in an article dated October 8, 2026, describing it as an opt-in vulnerability scanner for the open-source ecosystem. Opt-in means that a project takes part by choosing to join. Anthropic said that projects that join will receive thorough, periodic security scans by its strongest models at no cost. The service is informed by Anthropic's experience using Claude to find vulnerabilities during Project Glasswing. For the volunteers, the periodic schedule answers the wish for repeated checks, and the absence of a fee removes the budget obstacle.